A DevOps contractor is writing handover notes for a client's test setup linking Claude to a private server. She needs to record which hostnames the proxy's certificate covers and how long it lasts.

The server certificate that `/create-docker-mcp-tunnel` (mcp-tunnels plugin) generates is RSA 2048, signed by the user's own CA (certificate authority), and valid for 90 days. Its CN is the tunnel domain. The extensions come from this file:

```bash
cat > data/tls.ext <<EOF
subjectAltName = DNS:${TUNNEL_DOMAIN},DNS:*.${TUNNEL_DOMAIN}
authorityKeyIdentifier = keyid,issuer
extendedKeyUsage = serverAuth
EOF
```

The `subjectAltName` covers both the tunnel domain and its wildcard, `*.<tunnel-domain>`. The file also sets `authorityKeyIdentifier = keyid,issuer` and `extendedKeyUsage = serverAuth`. The signed result is written to `data/tls.crt`.